**Questions and answers on the Claude Files API after beta (C# SDK)**

*Does C# code still need the `files-api-2025-04-14` header?*
No. The Files API, which stores uploaded files that are then addressed by ID, is out of beta. From Anthropic C# SDK 12.41.0 onward, requests go through `client.Files` with no beta header, and older code that sends the header can be migrated off it.

*Which `using` directive brings in the file types?*
Add `using Anthropic.Models.Files;` for `FileUploadParams` and `FileMetadata`. The methods themselves, such as `Upload` and `Download`, hang off `client.Files`.

*Does the header change what comes back?*
It affects `ExpiresAt`, the `FileMetadata` property that reports when a file expires. Without the header, a file that never expires shows `null` there. A request carrying `files-api-2025-04-14` gets the field back only if the file has an expiry.

*What does `Download` return?*
It returns an `HttpResponse`, and you read the content from it in a second step. Call `ReadAsString()` to get a string, or `ReadAsStream()` to get a stream.

*How is a downloaded file written to disk?*
Open the response as a stream, create the local file, and copy one into the other:

```csharp
using System.IO;
using Anthropic;

AnthropicClient client = new();

using var download = await client.Files.Download("file_011CNha8iCJcU1wXNR6q4V8w");
await using Stream body = await download.ReadAsStream();
await using FileStream target = File.Create("output.csv");
await body.CopyToAsync(target);
```

The string passed to `Download` is the file's ID, and `output.csv` is the local destination path.